# Note for Managed Agents developers: what the claude-api skill does for you

Developers who build on Claude Managed Agents (beta), the Anthropic-hosted surface for server-managed stateful agents, use the same `claude-api` Agent Skill as developers on the Messages API.

**Language coverage.** Managed Agents material exists for all eight languages: Python, TypeScript, C#, Go, Java, PHP, Ruby and cURL. Messages API material covers the same eight. The tool runner (beta) is tracked separately, and it is covered for the first seven but is not applicable to cURL. A shell script that drives an agent with cURL thus falls within the skill's Managed Agents coverage.

**Getting the skill involved.** Claude Code bundles it. An Anthropic SDK import in the project triggers it automatically, and so does a request for help building with the Claude API. Typing `/claude-api` invokes it by hand.

**Changing models.** The `migrate` subcommand moves a codebase to a newer Claude model. Imagine a repository in which `src/` holds the code to upgrade. This prompt limits the work to that directory:

```text
/claude-api migrate everything under src/ to the latest Claude Opus model
```

Had the prompt named a model and nothing more, the skill would hold its edits and ask for a scope. The three options are the entire working directory, a subdirectory or a list of files. Managed Agents code gets exactly the question that Messages API code gets.